**Sorting an agent's tools by what they can do**

Does the tool run commands, change files, reach the web, write or send data, or use a credential? A yes puts it in the group to watch on a Claude Managed Agents (beta) agent. Running commands is `bash`, changing sandbox files is `write` and `edit`, and web access is `web_fetch` and `web_search`, which makes five of the eight built-in tools. Reading sandbox files with `read`, `glob` or `grep` falls outside the group. MCP and custom tools join it if they write or send data, as does anything credential-backed. The group's name is powerful tools.